**One discussion or many tasks: which kind of new thread?**

Two situations call for new Slack threads when working with Claude Tag, and they have different answers. If you hold a list of unrelated tasks, ask Claude in plain words to start a thread for each, which fans the work out across the channel. If a single discussion is already under way and you want it to continue in a fresh thread, the tool for that is the `!fork` command.